`deletion_protection` guards resources in the Anthropic Terraform provider, which is in beta, against being destroyed or replaced. It is on by default, though not every resource type has it. While a resource is protected, an attempt to destroy or replace it fails. Protection must first be turned off in a separate apply, and only afterwards can the removal or replacement go ahead.